**Q: I got past the Linux serial permission error by running the m5-onboard script with sudo. My guess is that it's only a stopgap and there's a proper fix. Right?**

Correct. In the cwc-makers plugin's m5-onboard skill, which provisions M5Stack ESP32 boards, running `sudo python3 scripts/onboard.py ...` is described as working for a one-off. The long-term fix is to add your user to the group that grants serial-port access:

```bash
sudo usermod -aG dialout $USER
# log out / log back in — group change only takes effect for new sessions
```

Logging out and back in is required, since existing sessions don't pick up the new group. The skill calls group membership strictly better than sudo because pyserial, the serial library it uses, can open the port cleanly in user mode from then on. It lists `dialout` for Debian, Ubuntu and Arch, and `uucp` for Fedora.